**Can my Claude agent work on several features in parallel and mark each as finished once the code is written?**

*It seems faster, and we'd test everything at the end.*

The multisession development pattern for Claude's memory tool advises against both habits. In that pattern, the agent keeps a progress log and a feature checklist as memory files under `/memories`, and every new session starts from what they say. Its key principle has two halves: work on one feature at a time, and mark that feature complete only after end-to-end verification confirms that it works. Written code alone does not count as complete. Following this rule keeps the progress log accurate from session to session, which matters because later sessions take it as their starting point.